Claims keep bouncing back to a revenue cycle specialist, and he has taken to eyeballing every code before submission without being sure which ones can be billed. The `validate_code` tool of Claude's ICD-10 connector answers that question. It checks whether a code exists in the database and whether it is valid for HIPAA-covered transactions. It also distinguishes billable codes from category headers, the shorter grouping codes that are not valid for billing. Revenue cycle teams can use it before claim submission to reduce denials. With ICD-10 Codes connected, he asks Claude, "Is E11.9 valid for HIPAA transactions? What's the full description?" For an inpatient procedure he can ask, "Validate this procedure code 0DTJ4ZZ - is it valid for inpatient hospital billing?"